# The anatomy of a Managed Agents deployment

In Claude Managed Agents, a deployment is a configured instance of an agent. The deployment ties the agent to what it needs in order to run autonomously: an environment, credentials, initial events and, optionally, a schedule. The Claude API represents it as a `BetaManagedAgentsDeployment` object, which is what the beta Unpause Deployment endpoint returns.

The example object for a deployment named "Daily order report" has eighteen top-level fields. They can be read in groups:

- **Identity:** `id` (a value such as `depl_...`), `type`, `name`, `description` and `metadata`.
- **What it binds:** `agent`, `environment_id` (such as `env_...`), `vault_ids` (entries such as `vlt_...`), `resources`, `initial_events` and `schedule`.
- **State and history:** `status`, `paused_reason`, `created_at`, `updated_at` and `archived_at`.
- **Other settings:** `async_tools` and `budget`.

Three of the bound parts show how the example report gets made. The `agent` field points at an agent by ID together with a version number:

```json
"agent": {"id": "agent_011CZkYpogX7uDKUyvBTophP", "type": "agent", "version": 1}
```

The instruction lives in `initial_events`, an array that here holds one `user.message` event whose content is a list of text blocks:

```json
"initial_events": [
  {"content": [{"text": "Compile yesterday's orders into report.md.", "type": "text"}], "type": "user.message"}
]
```

Timing comes from `schedule`. In the example its `type` is `"cron"`, its `expression` is `"0 9 * * 1-5"` and its `timezone` is `"America/Los_Angeles"`, which yields a report every weekday morning. The same object reports `last_run_at` and lists future timestamps in the `upcoming_runs_at` array.